Five headings sort the recipes that anthropics/claude-cookbooks offers to developers building with Claude. Classification sits under Capabilities, the calculator notebook under Tool Use and Integration, Pinecone under Third-Party Integrations, vision under Multimodal Capabilities, and prompt caching under Advanced Techniques. Together those five categories make up the "Table of recipes" in the README of the Claude Cookbooks.